**Are Inference hooks a single on/off toggle, or do I get any say in how they behave?**

You get several decisions. When configuring Inference hooks for a Claude Enterprise organization, you choose what to check and how failures are handled. You can also set up and test your AI security server (the HTTPS service that returns allow or deny verdicts) and enforce its verdicts.

Three settings shape what is checked. **Check prompts and tool calls** is on by default and is required for `prompt` and `tool_call` events. **Validate tool calls** enables `tool_call` events, and **Check files** enables `file` events for the beta file checks. The verdict timeout is configurable too, with a 5-second default. All of this requires the `organization:manage` permission in claude.ai, which only Owners and Primary owners hold.